**Running a dev server in the TypeScript Agent SDK sandbox on macOS**

A dev server started by a sandboxed Bash command needs to listen on a port, and other processes may need to connect to localhost. On macOS, the TypeScript Agent SDK grants both abilities through one network flag that is `false` until you change it. Add it under `network` in the `sandbox` option of `query()`:

```typescript
sandbox: {
  enabled: true,
  network: { allowLocalBinding: true }
}
```

The `SandboxNetworkConfig` type declares this flag as `allowLocalBinding`.